# Copy Review: A Directory Site Built on Official MCP Registry Data

A team has built a site that displays Model Context Protocol (MCP) servers pulled from the official MCP Registry, which is currently in preview. The reviewer checked the draft text against the Registry's Terms of Service.

**Draft headline:** "We've partnered with the Official MCP Registry to provide this data."

Rejected. The term "Official MCP Registry" is permitted only where it clearly refers to the Registry and suggests no affiliation, endorsement or sponsorship. This sentence is one that the Terms name as forbidden. "This data comes from the Official MCP Registry" is permitted and replaces it.

**Draft tagline:** "We're the premier destination to view Official MCP Registry data."

Rejected for the same reason, as "This is the website for the Official MCP Registry" would be.

**Draft footer:** "All servers shown here are public domain."

Incorrect. The CC0 1.0 Universal public-domain dedication applies to Registry Data, which includes server metadata such as schema name and description, URLs and identifiers. It does not extend to the packages in third-party registries that a listing points to. Suggested wording: "Registry metadata is dedicated to the public domain under CC0 1.0 Universal; this dedication does not cover linked packages."

**Draft badge:** "Guaranteed safe by the Registry."

Remove it. The Registry is offered "as is" and carries no warranties. It makes no guarantee about the safety, accuracy, completeness, durability or availability of listed servers or Registry Data, and its operators take no responsibility for them. A more accurate notice tells visitors to evaluate each server and its suitability for their use case before they decide to use it, which the Terms highly recommend.